Whether a workload lives in a Kubernetes pod, on a virtual machine or on a bare-metal host, it can reach the Claude API using an identity from Idira Secure Workload Access (SWA), provided the SWA Agent runs there. It trades the SWA-issued JWT-SVID, a short-lived token carrying its SPIFFE ID, for an Anthropic access token. The Claude Platform feature that performs this trade is Workload Identity Federation, or WIF.